Legacy is the `Claude Tag version` value for the earlier, per-user Claude in Slack, which came before Claude Tag (Claude working in Slack channels with its own accounts in a team's tools). In a Slack workspace paired for Claude Tag, Legacy no longer answers in channels, and an admin can't switch a scope (the Slack root, a workspace or a channel) over to it. One-to-one direct messages are unaffected. Group DMs are affected: Claude Tag doesn't answer them in a workspace that is still set to Legacy. Organizations that never used the earlier Claude in Slack can ignore this version.